To give every session on a Claude Code Remote Control server, the process that other devices connect to, the values from a JSON settings file, you need v2.1.321 or later and a path to the file, since inline JSON text is not what the option takes. Those values rank at the precedence that `claude --settings` would give them. Position matters: write `--settings` after the `remote-control` subcommand rather than before it.

```bash
claude remote-control --settings ./remote-settings.json
```